Rejecting a subagent's paused tool call in a Claude Managed Agents (beta) multiagent session takes just the ID of the call and the word `"deny"`; letting it proceed takes `"allow"`. Although the request arrived tagged with a `session_thread_id`, the client does not return that value, because the server routes the answer by `tool_use_id`. The event that carries the decision is `user.tool_confirmation`, sent here with the Python SDK:

```python
client.beta.sessions.events.send(session.id, events=[{
    "type": "user.tool_confirmation",
    "tool_use_id": event.id,
    "result": "deny",
}])
```